tlog-tiles, the open C2SP format followed by Anthropic's Access Transparency transparency log (beta), is the basis for building your own verifier in place of `axt-verify`. Choose a tlog-tiles library that supports ECDSA note keys, then implement Anthropic's verification checklist with it: vet the verifier keys against the published fingerprints, get the latest checkpoint, check its origin and signatures, prove the log is append-only, prove each event's inclusion, re-check events seen earlier, and save the verified checkpoint and event records.